After blanking out an old history entry for a recipe-planning agent, Kenji wants to parse the reply. He had assumed the API would send back a bare acknowledgment and had written his code to discard the body.

The beta Redact a Memory Version endpoint of the Claude API on Amazon Bedrock returns a full object, of type `BetaManagedAgentsBedrockMemoryVersion`. This object represents a single entry in the history of a memory on Amazon Bedrock. It records one change and who made that change, so it describes a version and not the whole memory or the whole store.

Kenji should therefore parse the response to `POST /anthropic/v1/memory_stores/{memory_store_id}/memory_versions/{memory_version_id}/redact` as a memory version. Its `redacted_at` field is the one that tells him whether a version was redacted, and the example response shows the author of the change in `created_by`.